A team behind a language-tutoring service keeps a planning spreadsheet with three columns per model: when it becomes usable, when it goes away, and how much lesson history fits in one request. After deciding to pay for Claude through AWS, they began a second sheet, assuming the AWS route would have its own values.

With Claude Platform on AWS, which Anthropic operates and AWS bills, one sheet mostly suffices. New models typically launch there on the same day as on the first-party Claude API; "typically" means the team should still confirm availability before a release. Deprecation and retirement follow the first-party lifecycle schedule, so those dates carry over. Context-window sizes are identical as well, which means the per-model limits the team recorded for the Claude API apply unchanged to their lesson histories.